A developer on an internal tools team keeps a simple inventory of everything connected to Claude at his company, with one line for each action that a connection exposes. The legal department has just added its request-tracking system, and he needs the exact names for his list.

The system is Sandstone, and its connector for Claude provides three tools, meaning named operations that Claude can call:

- `execute`
- `introspect`
- `search`

He can record two further details next to them. The connector works through the Sandstone API, which uses GraphQL, and it is limited to the signed-in user's workspace and permissions. Sandstone's Claude marketplace listing gives the three tool names without describing each one, and it points IT teams to technical documentation at https://docs.sandstone.com/mcp.